**Comparing the Kemory Plugin's Skills and Commands**

The Kemory Plugin, a Claude marketplace plugin for persistent cross-session memory, contains two skills and two commands. The skills are `kemory` and `kemory-setup`; the commands are `/login` and `/status`. Although the two skill names look alike, they address different needs.

| | `kemory` | `kemory-setup` |
|---|---|---|
| Subject | Using Kemory persistent memory well | Connecting Kemory and diagnosing it |
| Typical concern | Recalling, rating, storing and writing memories | A fresh install or a connection fault |

The `kemory` skill teaches four habits. It says to recall before re-deriving, so that memory is consulted before something is worked out again. It says to rate the memories that get used, and to store durable facts as they happen. Its last habit concerns wording: memories should be written so that semantic search can find them again.

The `kemory-setup` skill deals with the connection. It gets Kemory connected once the plugin has been installed. When something is wrong, it diagnoses cases in which the `kemory_*` tools are missing, the MCP server is unauthorised, or context injection is silent.

Of the two commands, `/login` handles the act of signing in. It signs the user in to Kemory through the browser, with no CLI to install and no API key to paste. Its purpose is narrower than that of `kemory-setup`, which covers both getting connected and diagnosing those three faults. The other command, `/status`, checks whether Kemory is actually working.